Kenji, a team lead at a game studio, prefers to write his guardrails for Claude by hand so that he controls the exact pattern. He opens a markdown file and realizes he is unsure of the syntax a rule needs.

The Hookify plugin in the Claude marketplace bundles a skill for this moment, named `writing-hookify-rules`. Hookify rules are markdown files configured with YAML frontmatter, and the skill is meant to be used when a user needs guidance on hookify rule syntax and patterns. It is also meant for requests such as "create a hookify rule", "write a hook rule", "configure hookify" or "add a hookify rule". Kenji can phrase his request to Claude in any of those ways, or ask about rule syntax directly, since both are the cases the skill is intended to cover.